**Q: Our repo just came out of observe mode, and my open pull request now shows "Observe mode ended: not evaluated yet" on the Claude Approvals check. Do I just wait for it to catch up?**

You need to trigger an evaluation. Either push a commit or rerun the Claude Approvals check, which someone with write access can do by posting a new comment with this alone on its first line:

```
@claude approvals rerun
```

Classifiers can run again on a rerun, and those runs are billed. Check your auto-merge setting before doing either: if the check passes and auto-merge is on, the pull request can merge at once. Observe mode is the mode in which the check ends neutral, which GitHub counts as passing.